**The phone:master scope in Zoom's classic OAuth model**

Anthropic's knowledge-work-plugins repository on GitHub contains a partner-built Zoom plugin, a Claude plugin for planning, building and debugging Zoom integrations. Among its reference files is `skills/oauth/references/classic-scopes.md`, which lists Zoom's classic OAuth scopes and, under each scope name, the APIs associated with it. The file cites developers.zoom.us/docs/integrations/oauth-scopes/ as the origin of its content.

The entry for `phone:master` carries the description "View and manage all sub accounts' Zoom Phone information". Both verbs in that description show up in the API list. Reading is represented by operations that begin with Get, List or Download, and writing by operations that begin with Add, Create, Update, Assign or Delete. Get a user's profile is a read, while Update a user's profile settings and Delete a phone number change data.

Part of the scope reaches the content of communications. For calls, it includes Download a phone recording, Get recording by call ID and Delete a call recording. For voicemail, it includes Download a phone voicemail, Get account voicemails and Delete a voicemail. Call records appear through Get user's call logs, Delete a user's call history and Get User AI Call Summary Detail. Text messages are covered by Post SMS message, Get SMS by message ID, Get account's SMS sessions, List SMS campaigns and Assign a phone number to SMS campaign, and faxes by Download fax file, Get account's fax logs and Get extension's fax logs.

A smaller group deals with reports and billing: Get operation logs report, Get call charges usage report, List past call metrics, List billing accounts and Get billing account details.